**Q: Want to log which tool gets called and with what arguments. Python Agent SDK. Do I parse a JSON string?**

No parsing is needed, because the arguments are already a dictionary. The Python Agent SDK represents a tool use request as a `ToolUseBlock`, one of its content block types. The dataclass has three fields: `id` and `name` are strings, and `input` is a `dict[str, Any]`.

```python
@dataclass
class ToolUseBlock:
    id: str
    name: str
    input: dict[str, Any]
```

A logging branch can read those fields directly:

```python
if isinstance(block, ToolUseBlock):
    print(block.id, block.name, block.input)
```

This block describes the request only. The outcome of running the tool is a different type, `ToolResultBlock`.